Two lookups came back in a ski-school booking assistant: instructor availability worked, and the equipment check threw an exception. The developer wonders whether the bad news should travel in a separate message.

In a hand-written Python loop on the Claude API, it travels together with the good news. One response can hold several `tool_use` blocks (Claude's requests to run tools), and all their results, failed or not, go into one list sent as a single user message:

```python
while response.stop_reason == "tool_use":
    tool_results = []
    for block in response.content:
        if block.type == "tool_use":
            entry = {"type": "tool_result", "tool_use_id": block.id}
            try:
                entry["content"] = json.dumps(run_tool(block.name, block.input))
            except Exception as exc:
                entry["content"] = str(exc)
                entry["is_error"] = True
            tool_results.append(entry)

    messages.append({"role": "assistant", "content": response.content})
    messages.append({"role": "user", "content": tool_results})

    response = client.messages.create(
        model="claude-opus-5-6",
        max_tokens=1024,
        tools=tools,
        messages=messages,
    )
```

The order is fixed: Claude's `response.content` is appended as the assistant turn, the full list follows as the user turn, and then the next request goes out.